**Falling back to a default when a setting has no value**

Fields in the frontmatter of a Claude Code plugin settings file can be absent or left without a real value:

```yaml
field1:
field2: ""
field3: null
```

A bash script deals with this by asking whether the parsed value is an empty string or the literal text `null`, and assigning something like `VALUE="default"` if so. The condition is written `[[ -z "$VALUE" ]] || [[ "$VALUE" == "null" ]]`, and it appears under "Empty Values" in the plugin-settings parsing guide of the plugin-dev toolkit.